An Admin API key for project tag requests is needed separately by each Claude organization that is linked under a parent organization. The project tag endpoints are a beta feature of Claude Platform for tagging claude.ai projects. Before sending a request, check which linked organization the project belongs to and use the key of that organization.